**Skipping up-front thinking doesn't carry over from Claude Sonnet 5.5 to Claude Opus 5.6**

Suppose a service runs on Claude Sonnet 5.5 with up-front thinking switched off, and the team changes only the model ID to `claude-opus-5-6`. Those Messages API calls now fail with status 400. The cause is this fragment of the request body:

```json
{ "thinking": { "type": "between_tools" } }
```

Claude Opus 5.6 has thinking on for every request and rejects `between_tools`. Deleting the `thinking` parameter clears the error, and so does replacing `"between_tools"` with `"adaptive"`.